**`allowManagedHooksOnly` and SSH plugin hooks**

`allowManagedHooksOnly` is a key in Claude Code's managed settings. Claude Desktop v7.37095.0 (2026-11-24) changed SSH plugin hooks in third-party (3P) deployments, and the key's effect depends on where it is `true`. On an SSH host, it stops the hooks on that host. On a person's computer, it keeps plugins' `hooks` folders off SSH hosts and stops those hooks on the computer. In either place, a new settings file needs `"parentSettingsBehavior": "merge"` to keep Desktop's policy.

```json
{
  "parentSettingsBehavior": "merge",
  "allowManagedHooksOnly": true
}
```